EFS offboarding is how a platform that provides Anthropic's Enterprise Frontier Safeguards (EFS) to its own customers ends the program for one of them. Three actions belong to it. The platform can shift the customer's traffic off EFS, take off the customer's eligibility mark, or delete the customer's user profile. Shifting traffic is the prescribed response when `programs.efs.status` on the user profile reads `rejected`. Customers who get zero data retention (ZDR) instead of EFS are an exception, since separate rules for stopping ZDR apply to them in that situation.